**`/rename` and `--name`: a session's messaging name**

The `/rename` command and the `--name` flag set the name that a Claude Code session answers to in cross-session messaging, the feature through which Claude sends text between your sessions. Setting a name is not mandatory. When you don't set one, Claude Code names the session itself, and for an interactive session that name is the one shown in listings of running sessions.